**Change request: new Cloud KMS key for Claude Models on Google Cloud (Anthropic managed)**

**Summary.** Create a customer-managed encryption key (CMEK) in Google Cloud KMS through the Google Cloud console and give Anthropic's service account access to it.

**Requester.** Tomasz holds the `roles/claude.admin` IAM role, which this product requires in place of the Organization Admin role used on Claude Platform. The other Claude Platform prerequisites apply, as do those tied to no product. He opens the Claude Console from Google Cloud.

**Input.** The implementer needs the Anthropic organization ID, meaning the UUID without the `org_` prefix. The Claude Console shows it at `https://platform.claude.com/settings/organization`. (Teams on claude.ai find it on the **Organization and access** page under **Organization settings**.)

**Location.** We chose `us-central1`. Any Cloud KMS location is accepted, and `us-central1` and `us-east5` give the lowest latency.

**Implementation steps.**

1. On the Key management page, open a key ring or create one.
2. Click **Create key** and enter a name. Set **Protection level** to HSM, **Key material** to Generated key, **Purpose** to Symmetric encrypt/decrypt, and **Algorithm** to Google symmetric key.
3. Under **Additional settings**, click **Add label**. Enter `anthropic-org-<ORGANIZATION_UUID>` with the ID in lowercase as the key and `true` as the value, then click **Create**.
4. On the key ring details page, tick the key's checkbox, open the **Permissions** panel and click **Grant access**.
5. Confirm that **Resource** shows the key. Stop if it shows the key ring or the project.
6. In **New principals**, enter `anthropic-cmek-client-us@gcp-anthropic-cmek-clients.iam.gserviceaccount.com`. Use only this address, never one sent by email or chat.
7. Select the role Cloud KMS CryptoKey Encrypter/Decrypter, click **Add another role**, select **Cloud KMS Viewer**, and click **Save**.